A podcast producer records interviews on Zoom and wants editing to begin automatically once the file can be fetched, which is a different moment from when the host presses stop. The event to subscribe to is `recording.completed`. According to the webhooks reference of the partner-built Zoom plugin in Anthropic's knowledge-work-plugins repository, it fires when a recording is processed and available.

It is one of eight recording events that Zoom can send to a webhook endpoint. During capture there are `recording.started` (cloud recording begins), `recording.stopped` (cloud recording paused/stopped), `recording.paused` and `recording.resumed`. Three more describe what later happens to the file: `recording.trashed` when it is moved to trash, `recording.deleted` when it is permanently deleted, and `recording.recovered` when it is restored from trash.